**Where can I see which plugins Anthropic officially offers for Claude Code?**

You have two places to look. Inside a Claude Code session, run the command below and open the **Discover** tab:

```
/plugin
```

If you would rather use a browser, go to claude.com/marketplace/plugins, part of the Claude Marketplace website.

Both show what Anthropic's official plugin marketplace lists. That marketplace is a catalog of plugins, and Claude Code adds it the first time you start an interactive terminal session, unless a managed policy blocks it. The **Discover** tab also lets you install a plugin once you find one you want.